A technical writer trims the planner prompt in the road trip planner quickstart (anthropics/claude-quickstarts) for brevity, and afterwards the second opinion on each itinerary stops appearing, with no error anywhere. The cause is how the handoff works. It is prompt-triggered: the "Review step" section of the planner prompt, in `agents/roadtrip-planner.md`, decides when the planner messages the reviewer. The user never asks for a review, and the app sends nothing to start one. Because nothing in the code triggers it, weakening that section makes step 4, the agent-to-agent review, silently disappear, which the project's CLAUDE.md warns about. The fix is to restore the "Review step" wording and re-run `./agents/setup.sh`, which publishes file edits onto the same resources.